**Model check: first test on replay**

The model check runs before anything else the Claude API asks about a replayed `thinking` block. It compares the model now reading the block with the model recorded in the block's `signature`. The block passes if the reader is the producing model itself, or belongs to a fixed set of other models that read that model's blocks. Claude Fable 5.1, for example, reads blocks from Claude Opus 5 and Claude Fable 5. The prefix check, on unchanged history, follows.